**Linear token growth in a tool-using Claude agent**

Linear token growth is the pattern that the Claude Cookbook tutorial "Automatic context compaction" (November 24, 2025) observed in an agent running without compaction, which is the replacement of old conversation history with a summary. With each tool use, the entire conversation history, including all previous tool results, is sent to Claude again, so every turn adds tokens to the input. In the tutorial's baseline run, built on the Anthropic Python SDK tool runner (`client.beta.messages.tool_runner`), per-turn input rose from 1,537 tokens on turn 1 to 9,475 tokens on turn 37 while processing five support tickets.